**Q: A teammate has no account on our ticketing system but can send messages to our agent's sessions. With workload authorization grants, can they reach the tickets through it?**

They use whatever access the agent has. In self-hosted Claude Managed Agents, workload authorization grants (beta) get an OAuth access token by way of a grant that identifies the agent and not a user. Anyone able to start one of that agent's sessions, or to message one, is exercising the agent's access. Before setting up grants, decide whether you trust everyone who can start or message the agent's sessions with what the authorization server allows that agent.